**Should I rewrite my C# `TryPick*` code as string comparisons for v13?**

*I read that `Type` is checked by string now, so I figured union handling changed too.*

Leave that code alone. `TryPick*`, `Switch`, and `Match` are unchanged in the Claude C# SDK v13 (API version `2026-10-21`) and remain the way to tell a union's variants apart. The string comparison replaces something narrower: checks that compared a required one-value `Type` with its enum, which v13 removed. Here is the change for a beta Managed Agents message event:

```csharp
// Before
if (message.Type.Value() == BetaManagedAgentsAgentMessageEventType.AgentMessage) { }

// After
if (message.Type.GetString() == "agent.message") { }
```